**Guide: matching a firm's pre-deployment questions to Anthropic's October 20, 2026 webinar agenda**

In describing its webinar "Claude for Financial Advisors: Your Cowork Security and Compliance Questions, Answered," Anthropic named three things that a wealth management firm needs to know exactly before it enables Cowork and links it to its CRM (customer relationship management), custodian and portfolio systems. This guide pairs each of the three with the announced agenda items closest to it. The agenda listed topics to be covered and did not give the answers in advance.

**If the open question is how client data is handled:** one agenda item dealt with the handling of client data and PII (personally identifiable information), both in Cowork and through connectors. Three subtopics were named under it: retention, model training and Anthropic's access to the firm's data.

**If the open question is what the firm's admins control:** a second item covered the admin controls available for connectors and plugins. Anthropic specified read versus write access, permissions, and how to revoke those permissions.

**If the open question is how the product fits the firm's compliance obligations:** the two remaining items come closest. One concerned the audit, logging and supervision options "available today," which ties that item to the time of the October 2026 session. The other concerned how protections differ by plan, along with what documentation a firm can draw on for its vendor diligence review.